"Developer API key" is a category with more than one type inside it. On Claude Platform the term covers keys for the APIs that call Claude, such as Messages, Files, and Managed Agents, and its types include personal keys and service account keys. A service account is a named identity in an organization that isn't a person.